**A repeated artifact publish that Claude Code stops**

Sometimes Claude retries a publish that was turned away earlier because a newer version of the artifact existed. When Claude Code blocks that retry, the artifact stays as it was and the file Claude publishes from receives no writes. As long as Claude goes on to publish, the user has nothing to do. The block is shown in red below the Artifact call, beginning either `Not published: Claude sent the same content again after a newer version of the artifact turned it away` or `Not published: Claude sent its changes again over the same file after a newer version of the artifact turned them away`.